To learn whether Enterprise Frontier Safeguards (EFS, beta) on Google Cloud's Agent Platform has finished using a replaced Cloud Storage bucket for new data, retrieve the project's data controls through the data controls API (beta, Claude API). The bucket is moved to the retired list only after that use has ended. Even then it must keep working, with its granted access, until its listed expiry time. That list is `retired_buckets`, which Java or PHP code reads as `retiredBuckets` and C# or Go code reads as `RetiredBuckets`.